An HR generalist notices that a year-old wiki page can outrank yesterday's message when she asks about a policy, while recent items rise when she asks how a project is going. The search-strategy skill in Anthropic's enterprise-search plugin scores each result on four factors, keyword match, freshness, authority and completeness, and weights them by query type.

In that order, Decision queries use 0.3, 0.3, 0.2 and 0.2. Status queries use 0.2, 0.4, 0.1 and 0.3. Document queries use 0.4, 0.2, 0.3 and 0.1. Factual queries use 0.3, 0.1, 0.4 and 0.2. Her policy question is Factual, where authority weighs most at 0.4 and freshness least at 0.1. Her progress question is Status, where those two weights are reversed: freshness counts 0.4 and authority 0.1.